**`api` and `read_api` scopes for the Claude Tag GitLab connector**

The `api` and `read_api` scopes are the two choices for the GitLab token that Claude Tag's GitLab connector uses. `api` gives Claude read and write access through the GitLab REST API. `read_api` limits Claude to read-only access. The scope is granted in GitLab when the token is created, which is the step before the token is pasted into the connector form in Claude Tag.